**How many different types do I need to catch for error events in a Claude API stream?**

One per SDK. Whatever went wrong, every error event sent after the stream has started reaches your code as the same type:

- Python: `APIStatusError`
- TypeScript: `APIError`
- C#: `AnthropicSseException`
- Java: `SseException`
- PHP: `APIStatusException`
- Go: `*anthropic.Error`
- Rust: `StreamError::Event`

Since the type doesn't reveal the cause, and the HTTP status is the stream's 200 or absent, tell errors apart by their `error.type` or, when present, their error code. A connection that drops in mid-stream is a separate failure, because it sends no error event.